**The MCP server**

Servers in the Model Context Protocol (MCP), specification version `2026-07-28`, provide specialized context and capabilities. They expose three kinds of things through MCP primitives: resources, tools and prompts. Each server operates independently with focused responsibilities and must respect security constraints. A server can be a local process, such as one for files and Git or for a database on the local machine, or a remote service, such as one for external APIs on the internet.